# Worked example: a key was uploaded inside an organization plugin

An Owner of a Claude Enterprise organization discovers that a plugin the organization uploaded for claude.ai and Cowork includes a file containing a key. Her first idea is to revert to an older version or upload a clean one. Neither removes the file. Claude's organization settings keep every version of a plugin: reverting leaves the whole list intact, and a newer version can be restored at any time with **Make this the current version**. The file disappears only when the plugin is deleted and added again.

She changes the key before anything else, since people may already hold a copy.

The clean package isn't ready, so she postpones deletion and sets the plugin to **Not available** for everyone, including the user groups that have their own setting for it. This hides the plugin from members and deletes nothing. It also has a gap: a plugin that an admin added in Claude Tag can still load when Claude works in a Slack channel.

When the fixed package is ready, she works in **Organization settings**:

1. On the **Inventory** tab of **Plugins & skills** (or the **Plugins** page), she deletes the plugin from the menu at the end of its row.
2. She uploads the fixed plugin.
3. She sets its availability again and recreates the group settings. Until she does, the plugin follows its marketplace's **Default access**.

One check remains. If the plugin's folder is, or ever was, inside another plugin's folder, the outer plugin's versions contain the inner plugin's files too. In that case she would have hidden the outer plugin during the wait, and she would delete and re-add it afterward.